Hardcoded numbers are barred from a model's projections, with one exception: the Assumptions tab. That rule sits beside four others, namely that formulas must link correctly from sheet to sheet, circular references must be absent, each year's balance sheet must balance, and switching among scenarios must work. Together they form the Model Integrity standard for the Excel financial model built in Task 2 of the initiating-coverage skill, which Anthropic publishes in the equity-research plugin of anthropics/financial-services on GitHub.